**Q: Our nonprofit has a data and tech team. What can they do with Claude beyond chat and documents?**

Anthropic's Claude for Nonprofits page points to two products. The first is Claude Code, a coding tool that Anthropic says developers at Code the Dream and Direct Relief use. Nonprofits with data and tech teams can apply it to cleaning up datasets, updating older systems or building dashboards. The second is the Claude Platform, on which a nonprofit can build new tools and services for the people it serves. Anthropic's examples are a curriculum coach for teachers and round-the-clock support for patients. Claude Code is included in the Claude for Nonprofits Team plan, and therefore in Enterprise too.